**Our Claude-based support agent covers wildly different kinds of requests. Can we send each customer to a more focused conversation?**

Yes. When a chatbot handles incredibly varied tasks, you can consider adding a separate intent classifier, a step that routes the customer's initial query. You build a decision tree in which queries pass through the classifier first and then go on to specialized conversations. Each specialized conversation has its own set of tools and its own system prompt. An insurance company, for instance, might route quote requests to one conversation and policy questions to another. The method needs an additional call to Claude, which can increase latency. Before adding this layer, consider optimizing your prompts and adding tools to the existing prompt.